**Why does the API tell me to contact my account team when my token is valid?**

*Auth seems fine and the bucket fields look right, but registering our S3 bucket keeps failing with that message.*

Being able to make these requests and being approved are separate things. Customer-owned storage belongs to Enterprise Frontier Safeguards (EFS, in beta), and Anthropic has to approve your organization to use it. Without that approval, registering an External Storage (Anthropic's record of your bucket) fails, and the response directs you to your Anthropic account team.

A different refusal is also about the organization. Check `error.details.error_code` in the response body: the value `organization_not_eligible` means that customer-owned storage isn't available to your organization.